On a game studio's writing team, Hana sends the same enormous lore document to Claude before each question about a character. She has already made one request with the document marked for storage and wants to know when things actually get faster.

The speedup arrives on the next request. With prompt caching in the Claude API, once a cache entry exists, a later call with the same content and the same `"cache_control": {"type": "ephemeral"}` parameter is a cache hit: it reads from the cache instead of processing all the tokens again. Hana therefore keeps the lore block's text and its `cache_control` unchanged between calls.

The Claude Cookbook tutorial (August 14, 2024, `claude-sonnet-4-5`) measured this on a book of about 187,000 tokens. The cache hit took 3.66 seconds against 6.86 seconds for the non-cached call, a 1.9x speedup. The `cache_read_input_tokens` usage field confirms the hit.